**Decision guide: which verdict fits under `/fact-check`?**

The research agent in Anthropic's claude-agent-sdk-demos repository has a `/fact-check` command whose prompt tells Claude to break a claim into components and give each one a verdict. Five verdicts are available, and the state of the evidence decides among them.

- When strong evidence supports the component, the verdict is **TRUE**.
- When strong evidence contradicts it, the verdict is **FALSE**.
- When some aspects are correct and others are not, **PARTIALLY TRUE** applies.
- When the available sources cannot confirm it, the label is **UNVERIFIABLE**.
- When it is technically true but lacks context, it is **MISLEADING**.

TRUE and FALSE both require strong evidence. The MISLEADING label covers a different case, in which the statement is technically true and the problem lies in the context that it lacks.

After the verdicts, the command has a separate step called context analysis. There Claude is to ask three questions about the claim:

- Is it missing important context?
- Does it present outdated information as current?
- Are caveats being omitted?

The overall result goes at the top of the command's output, a template titled FACT CHECK REPORT. Its header has three lines:

```
Claim: [Original claim]
Verdict: [TRUE / FALSE / PARTIALLY TRUE / MISLEADING / UNVERIFIABLE]
Confidence: [HIGH / MEDIUM / LOW]
```

The same five labels used for components appear on the Verdict line. Confidence is recorded separately on a three-level scale of HIGH, MEDIUM or LOW.